A backend developer named Tunde is writing a helper that withdraws unaccepted invitations to his company's organization. His first draft takes an email address as its argument, and he is unsure where in the request to put it.

The Claude API's Delete Invite endpoint, which deletes a pending invite, identifies its target by ID. It has exactly one path parameter, `invite_id`, a string containing the ID of the Invite to delete. A path parameter is a value placed inside the URL itself:

```
DELETE /v1/organizations/invites/{invite_id}
```

An Invite ID looks like `invite_015gWxCN9Hfg2QhZwTK7Mdeu`, so a completed path reads `/v1/organizations/invites/invite_015gWxCN9Hfg2QhZwTK7Mdeu`. Tunde changes his helper so that its argument is the Invite ID string, and he builds the URL from that value.